**Q: I set up a scheduled task in Claude Desktop for 8:00 AM on weekdays, and it started at 8:07. Is something broken? Our company runs the third-party version.**

That delay is normal. In Claude Desktop on third-party (3P), a recurring task starts up to ten minutes after its scheduled time. If you need it on the dot, turn on **Run at the exact time** for that task on the Claude tab's **Scheduled** page.

A scheduled task is a prompt that you save with a schedule, such as every weekday at 8:00 AM, on the **Scheduled** page in either the Claude tab or the Code tab. At each scheduled time, the app runs the prompt in a new session, even when you're away.